Months after rolling out Claude Desktop at a research station, operations manager Fiona realizes that every machine still runs the version it was installed with. When a scientist reports a glitch, she assumes that Anthropic already has a record of it.

Both points trace back to the configuration she chose. The station uses the Locked down security profile for Claude Desktop on third-party (3P), an example set of keys for air-gapped or maximally restricted environments. With it, Anthropic receives no telemetry or logs from the app and does not deliver updates. The profile sets `disableEssentialTelemetry`, `disableNonessentialTelemetry` and `disableAutoUpdates` to `true`.

Fiona's team therefore owns log collection and update distribution, and the profile points `otlpEndpoint` at the organization's own collector. If she would like Anthropic to diagnose issues and ship fixes, the Standard profile keeps telemetry and auto-updates on.